**Migrating from SDK retries to the `fallbacks` field (Python)**

Suppose your app uses the client-side fallback middleware, where the SDK retries a refused request, and you want the Claude Messages API to retry on the server instead. Server-side fallback is in beta. Move over in four steps.

1. **Confirm the model.** Support covers Claude Opus 5.6, Claude Opus 5.5, Claude Opus 5, Claude Sonnet 5.6, Claude Sonnet 5.5, Claude Fable 5.2, Claude Fable 5.1, Claude Fable 5, Claude Mythos 5.2 and Claude Mythos 5.1. For any other model, stay on client-side fallback.

2. **Remove what conflicts.** `fallbacks` can't share a request with the client-side middleware, so take the middleware off these calls. The field also can't be used with a fallback credit token or with batch processing.

3. **Add the field and the beta.** The beta is required, and it can be `server-side-fallback-2026-06-01` or `server-side-fallback-2026-07-01`. The value `"default"` selects the model that Anthropic recommends for the refusal's category, and a category with no recommended model stays refused.

```python
client = anthropic.Anthropic()

response = client.beta.messages.create(
    model="claude-opus-5-6",
    max_tokens=1024,
    fallbacks="default",
    messages=[
        {"role": "user", "content": "How do I prevent buffer overflows in C?"}
    ],
    betas=["server-side-fallback-2026-07-01"],
)
print(response.model)
```

4. **Update history handling.** A response can now contain a `fallback` content block, which marks where one model handed over to the next. Leave that block in the assistant turn when you send the history back, and repeat both `fallbacks` and `betas` on every later request. Streaming has one exception: if the first model had already written part of the response, certain blocks must be dropped from the returned turn. Anthropic lists them under "Send the turn back."